Paused scripts get special handling at the session budget cap in Claude Managed Agents (beta) sessions with async tools. The server can pause scripts because the agent has a lot of unread output. At the cap, it ends those scripts once none of that thread's calls runs or waits on you. Keeping them requires raising or removing the budget before any of the thread's open calls gets a result. If a call waits on you, the budget change has to come before your answer.